**A blocked meeting invitation is readable on the calendar**

Claude can read a meeting as a calendar event even when the invitation email has a Microsoft Purview label on the organization's blocked list. Calendar events receive no label check. The same is true of Teams messages, meeting transcripts, and SharePoint pages and lists. An Owner who expects those sources to be kept from Claude shouldn't rely on sensitivity label blocking for them, because this Enterprise plan beta doesn't cover that content.